**Choosing a Python MCP helper by the call it feeds**

With a self-managed Model Context Protocol (MCP) client, the Claude API call being made determines which converter in Anthropic's Python SDK to use:

| Call | Input | Helper |
| --- | --- | --- |
| `client.beta.messages.tool_runner()` | MCP tool | `async_mcp_tool` |
| `client.beta.messages.create()` | MCP prompt message | `mcp_message` |
| `client.beta.messages.create()` | MCP resource as a content block | `mcp_resource_to_content` |
| `client.files.upload()` | MCP resource as a file | `mcp_resource_to_file` |

One import path serves all four rows, `anthropic.lib.tools.mcp`. Using it means installing the SDK with its `mcp` extra on Python 3.10 or newer.